A beekeeper's hive-log assistant gets opened once every few weeks. Its developer saved only the chat bubbles shown on screen and rebuilt each request from them, adding today's date to the system prompt. Reopened chats now return 400 errors.

On Claude models with preserved thinking, such as Claude Opus 5.6, a change to the system prompt, the tools, or an earlier message can invalidate the thinking that follows it. The Claude API's prefix check then fails. Resuming has no special mode: it is an ordinary next request.

Save what you sent and what you received, including each response's whole `content` array and any context your code attached to a message. On resume, send `system`, `tools`, and the earlier `messages` with the values they had. The new date goes in its own text block of the new user message.